The payroll-prep skill in Anthropic's Small Business plugin tells Claude to pull the active employee list and compare it to the last run. A mid-period new hire calls for confirming the start date and that hours before it are excluded. A termination calls for confirming the final date, any unused paid time off (PTO) payout that is owed, and whether state rules give the final check different timing. For someone on leave, Claude confirms whether the leave is paid or unpaid and whether PTO is being drawn.